# Decision guide: when to use ip-clause-review and what it leaves to you

`ip-clause-review` is a skill in the ip-legal (IP Counsel) plugin of the GitHub repository anthropics/claude-for-legal, published by Anthropic. The questions below help a lawyer decide whether it fits the job and what to expect back.

**Does the document contain IP terms?** The skill is intended for employment, consulting, statement of work (SOW), vendor and licensing agreements. It also applies when someone wants assignment language or license scope checked, or when an agreement with IP provisions is pasted or attached. Its coverage is assignment, ownership, license grants, warranties and indemnities.

**Do rights move in more than one direction?** A collaboration agreement in which both parties contribute and receive rights, or a reseller agreement with flow-through IP, can leave the company's side unclear. Expect Claude to ask whether the company is granting rights, receiving them or both. Answering "both" leads to a separate review of each direction.

**Could a clause allocate IP either way?** The call stays with the attorney. Claude's instruction is to flag such a clause for review and lay out the factors on each side, and it is told never to decide a subjective allocation question silently.

**What do you need from the result?** The skill aims at a memo that a lawyer can act on in one pass. For each IP clause it should say what the clause does, how it deviates from market or from the team's standard position, what the risk is and, where appropriate, the specific redline to propose. The memo opens with the work-product header and the bottom line, continues with the assignment gap check and the clauses by severity, and ends with consistency flags, a jurisdiction note and approval routing.